Kwame founded a small startup and keeps a mental list of companies he would like to partner with. He uses Crossbeam and wants to know whether its connection to Claude has anything for that list, or only for partners he already has.

The Crossbeam plugin in the Claude marketplace lists three tools with "wishlist" in their names:

```
get_partner_wishlist
invite_wishlist_companies
open_wishlist_invite_picker
```

Two of them, `invite_wishlist_companies` and `open_wishlist_invite_picker`, mention invitations. The plugin also lists one tool with a "search" prefix, `search_crossbeam_knowledge`. All four belong to the plugin's set of 16 tools. Kwame can add them by selecting "Add to Claude" on the Crossbeam listing, which connects his Claude workspace to Crossbeam through the Crossbeam MCP Server.